**Claude's default formatting of structured data (Claude with Amazon Bedrock)**

Default formatting is what Claude adds on its own when a prompt asks for structured data. The Claude Academy course "Claude with Amazon Bedrock", which names no particular model version for this behavior, describes it this way: asked for JSON, Python code or a bulleted list, Claude tends to surround the content with explanatory text, headers or markdown formatting. That presentation works well for documentation. It gets in the way when the raw data alone is needed, either for a person to copy or for a program to use.